# Two places that govern web access in Claude Managed Agents

Web access in Claude Managed Agents is shaped by two separate objects. The agent config decides whether the web tools exist for the agent. The environment config, which describes the sandbox and can be shared across agents, has a `networking` setting that may limit where those tools reach.

On the agent side, `web_fetch` reads a URL and `web_search` finds pages. Both belong to `agent_toolset_20260401`, alongside `bash`, `read`, `write`, `edit`, `glob` and `grep`. Writing only `{type: agent_toolset_20260401}` enables all eight. The recommended baseline names the two web tools and disables them:

```yaml
configs: [{name: web_fetch, enabled: false}, {name: web_search, enabled: false}]
```

A tool moves to `enabled: true` when the job has a specific need for it. Being open-ended or general-purpose does not count as such a need. If the sites are known beforehand, they go into the tool's `allowed_domains`.

On the environment side, `limited` is the single `networking` choice that constrains the web tools, and it confines them to the hosts in `allowed_hosts`. Under any other choice the environment places no restriction on them, which is one reason to state their status explicitly in the agent config.

The two layers interact under `limited` networking. Known sites must be entered in `allowed_hosts` as well as in `allowed_domains`, and with no hosts listed the web tools return no page or search result. An entry in `allowed_hosts` also has a wider effect than an entry in `allowed_domains`: it opens that host to the sandbox too, not just to the web tool.